**Three outcomes and the causes behind them**

The top-level `evaluated_permission` field on a tool-use event in Claude Managed Agents (beta) holds one of three strings: `"allow"`, `"ask"`, or `"deny"`. That string says what happened to the call. The reason is found in the `evaluation` object, whose `type` names the policy responsible.

*Allow.* With `{"type": "always_allow"}`, the policy let the call through with no check. With `{"type": "auto", "evaluated_permission": {"type": "allow"}}`, the server evaluated the call and allowed it. This form carries no `reason_code`.

*Ask.* The call is paused for approval. Either the resolved policy demands it, shown as `{"type": "always_ask"}`, or `auto` could not decide, shown as `{"type": "auto", "evaluated_permission": {"type": "ask", "reason_code": "indeterminate"}}`.

*Deny.* Three causes exist. An `auto` evaluation with `reason_code` `"high_risk"` means the server judged the call high-risk. An `auto` evaluation with `"indeterminate"` means the denial came without a determination, for example because the organization has run out of credits or reached a spend limit. A denial with no `evaluation` means the agent named a tool that the session does not have enabled, so no policy was ever consulted.

Note that `"indeterminate"` appears with both `ask` and `deny`, so the code alone does not identify the outcome. Under `auto`, the nested `evaluation.evaluated_permission.type` always equals the top-level string, and either one can be read. The `reason_code` is meant for client logic and audit records, not for display to end users.

One more gap affects old data. Events recorded before `evaluation` was introduced lack the object. Interpret an old `"allow"` as `always_allow` and an old `"ask"` as `always_ask`.